The roi-attribution skill in the Common Room plugin states a limit of the data: rep action rows can't be filtered by account, contact or domain. As a result, it says, whole-funnel attribution isn't possible yet. When a question depends on it, Claude is told to say so up front and to offer the closest path that can be answered. The skill also forbids estimating attribution from a sample and presenting the result as a total.